**Q: Our Docker Compose MCP tunnel for Claude Enterprise lost all of `data/`, and there's no current backup. Can I rebuild it?**

Yes, in five steps. Commands run in the install's deployment directory.

1. Create the directory:

```bash
sudo install -d -m 0700 -o 65532 -g 65532 data
```

2. Store your connect token again, but leave the stack stopped.
3. Put the certificates back, by copying them in or by running setup with a new token, depending on your certificate option and host.
4. Once setup passes or the copy is done, create both containers again. Skip this if the procedure for switching to a certificate authority (CA) that setup added has already recreated them.
5. If the connect token you stored is new, have an Owner (Owner or Primary Owner) revoke the old token.